# Questions and answers: short Claude Code records in the Compliance API

Some activities returned by the Claude Compliance API at `GET /v1/compliance/activities` have few fields of their own, and the type carries most of the meaning.

**Which record shows that a webhook's signing secret changed?**
`claude_code_security_webhook_secret_updated` does. It says the HMAC signing secret for a Claude Code Security webhook was rotated, and it names the affected webhook in `webhook_id`.

**What do the update and delete records for a webhook contain?**
Both `claude_code_security_webhook_updated` and `claude_code_security_webhook_deleted` require `actor` and `webhook_id` and may include a nullable `scan_project_id`. The rotation record has that shape too, and `claude_code_security_webhook_created`, the fourth type tracking Claude Code Security outbound webhooks, shares those fields and adds more.

**Could an update record mean the webhook now covers different projects under a new scope?**
No. The scope (`single_project`, `organization_shared_projects` or `all`) is recorded in the creation activity and can't be changed later.

**What does `claude_code_usage_data_deleted` cover?**
It covers the whole organization: all of its Claude Code usage data was deleted from its usage analytics. The record requires `actor`, and its other fields, apart from `type`, are the optional `id`, `created_at`, `organization_id` and `organization_uuid`.

**Does that record have a `deleted_all` flag?**
It has none, because the type already means that all of the data was deleted. Such a flag appears on types that report other changes too, such as `claude_code_team_memory_updated`.